Leaving Claude Opus 4.7 while keeping `high` as the default effort on the Claude API narrows the current lineup to one choice. That choice has always-on adaptive thinking, a June 2026 knowledge cutoff, a 1M context window, and a 128K max output. The trade is price: $8 / $40 per million input / output tokens instead of $5 / $25, making it the only current model more expensive than Claude Opus 4.7. The model is Claude Fable 5.2.